Brainstorming on a whiteboard, building a sheet and sharing data are all tasks that users can now carry out directly in Claude. Anthropic added these three abilities in a single launch, and the products that provide them are named Claude Whiteboards, Claude Sheets and Claude Data.